**Python example: Claude Opus 4.6 on Bedrock's US regional endpoint**

*First week on AWS here. Which Python class do I use to call Claude on Amazon Bedrock, and what makes the call go through the US?*

Import `AnthropicBedrock` from Anthropic's Python SDK and give it an `aws_region`. The `us.` at the start of the model ID selects the US regional endpoint (CRIS) on `bedrock-runtime`:

```python
from anthropic import AnthropicBedrock

client = AnthropicBedrock(aws_region="us-west-2")

message = client.messages.create(
    model="us.anthropic.claude-opus-4-6-v1",
    max_tokens=256,
    messages=[{"role": "user", "content": "Hello, world"}],
)
```

Mind the SDK version. The latest release sends API version `2026-10-21` by default, which models numbered 4.6 or lower don't support on Bedrock, so requests can return a 400 error. For Claude Opus 4.6, install with `pip install -U "anthropic[bedrock]<2"`.